Amara's team runs a research assistant built as a Model Context Protocol (MCP) client. When a server has the client query a language model, the client can also let that model work with tools, but nothing in its declared capabilities says so.

Under MCP 2026-07-28, she fixes this in `ClientCapabilities`, the object describing what a client may support. The `sampling` field means the client supports sampling from an LLM, and its optional `tools` sub-field states that the client supports tool use via the `tools` and `toolChoice` parameters:

```json
{
  "sampling": {
    "tools": {}
  }
}
```

A plain `{ "sampling": {} }` declares only minimum baseline support. Amara also records a warning for her team: the whole `sampling` capability is deprecated as of protocol version 2026-07-28 (SEP-2577) and remains in the specification for at least twelve months.